**I'm brand new to building Zoom Apps. What's the basic recipe for getting my code to react when something happens in Zoom?**

The events reference in the partner-built Zoom plugin for Claude shows three steps for the Zoom Apps SDK. Import `zoomSdk` from the `@zoom/appssdk` package. Await `zoomSdk.config()`, passing a `capabilities` array that names the events you want and `version: '0.16'`. After that call succeeds, use `zoomSdk.addEventListener` with the event name and a callback that receives the event object.

```javascript
import zoomSdk from '@zoom/appssdk';

await zoomSdk.config({
  capabilities: ['onMeeting', 'onParticipantChange', 'onAuthorized', ...],
  version: '0.16'
});

zoomSdk.addEventListener('onMeeting', (event) => {
  console.log('Meeting event:', event);
});
```

The `...` in the array is a placeholder for any further events your app subscribes to.